**Beginner question, sorry. I expected to attach a user's saved logins to the environment or the agent config, and I can't see where. Which object takes them?**

The session does. In Claude Managed Agents (beta), a vault holds one end user's credentials, and you reference it by ID in the `vault_ids` list when you create a session. In Python:

```python
session = client.beta.sessions.create(
    agent=agent.id,
    environment_id=environment.id,
    vault_ids=[vault.id],
    title="Alice's Slack digest",
)
```

Because the reference is set per session, one agent can define your product while each session carries a particular user's vault. Vaults are workspace-scoped, so any API key with access to the workspace can reference them at session creation. To revoke that access, delete the vault or credential.